# Logging in the Model Context Protocol

The Model Context Protocol (MCP) defines Logging as a standardized way for a server to send structured log messages to a client. The feature is deprecated as of protocol version `2026-07-28` (SEP-2577). The feature lifecycle policy keeps it in the specification for at least twelve months after the release of that revision, and only then does it become eligible for removal.

Logging divides the work between the two parties. The client decides how verbose the output is, one request at a time, through the request's `_meta` field. The server answers with notifications that carry a severity level, an optional logger name, and any data that can be serialized as JSON.

A server that emits log message notifications MUST say so by declaring the `logging` capability:

```json
{
  "capabilities": {
    "logging": {}
  }
}
```

Each log message is a JSON-RPC notification whose method is `notifications/message`. Its params are `level`, `data`, and optionally `logger`:

```json
{
  "jsonrpc": "2.0",
  "method": "notifications/message",
  "params": {
    "level": "error",
    "logger": "database",
    "data": {
      "error": "Connection failed",
      "details": {
        "host": "localhost",
        "port": 5432
      }
    }
  }
}
```

Here a logger named `database` reports a failed connection at `error` severity, and the nested `details` object shows that `data` is not limited to a string.

How such a message reaches a person is left open. The protocol mandates no user interaction model for logging, so an implementation can expose the messages through whatever interface pattern suits its needs.